**Four-breakpoint prompt caching and appended turns (Claude Messages API)**

Four-breakpoint prompt caching places a `cache_control` marker at the end of each of four segments: tools, instructions, RAG (retrieval-augmented generation) documents and conversation history. When the next request appends a new turn and leaves all earlier content unchanged, all four cached segments are reused. The condition is strict, because a change at any breakpoint invalidates that segment and everything after it. Reuse also depends on the cache lifetime, which is 5 minutes by default.